A Zoom user has to re-authorize an app, restarting the OAuth flow, once the refresh token expires, which commonly happens after about 90 days. Before then, the access token issued at authorization runs out after 1 hour, and every refresh request replaces both it and the refresh token with new ones. The partner-built Zoom plugin in Anthropic's knowledge-work-plugins repository lays out this sequence as its timeline for User OAuth and Device Flow.